One Python process at a real-estate listings company writes descriptions for two brands, each with its own project and workspace. The developer currently rewrites environment variables before creating each client.

That workaround is unnecessary with the beta SDK clients for Claude Models on Google Cloud (Anthropic managed), the Anthropic-operated Claude API reached through a Google Cloud project. A value passed to the constructor wins over the environment, so each client can carry its own settings:

```python
from anthropic import AnthropicGoogleCloud

rentals = AnthropicGoogleCloud(project="rentals-prod", workspace_id="wrkspc_...")
sales = AnthropicGoogleCloud(project="sales-prod", workspace_id="wrkspc_...")
```

The spelling of the two names depends on the language:

| Language | Names |
|---|---|
| Python, Ruby | `project`, `workspace_id` |
| TypeScript, PHP | `project`, `workspaceId` |
| Go | `Project`, `WorkspaceID` |

Go capitalizes the whole `ID` suffix.